**The default `effort` level varies by Claude model**

`effort`, the Claude API parameter that scales how many thinking and tool-use tokens a model spends, has a default that differs from model to model. It is `high` on the Opus and Sonnet models used in the Claude Cookbook's cost optimization guide of August 9, 2026, but that value should not be assumed for other models. When comparing model and effort combinations, set `effort` explicitly at each step instead of relying on the default.